**Step one of OpenTelemetry setup for the Anthropic SDK**

OpenTelemetry setup for the Anthropic SDK begins with installation: install the latest version of the Anthropic SDK, or upgrade to it. A second install applies only when the application doesn't use the OpenTelemetry SDK yet. In that case, add the OpenTelemetry SDK together with a console exporter, a component that prints spans (trace records of operations) to the console.